**Q: Canva designs: one at a time or all at once?**

All at once within a batch, under the social-content-engine skill in Anthropic's small-business plugin. The skill tells Claude to generate in parallel, in this order: fire every design in the current batch together, poll all the jobs concurrently, and, once all of them are complete, export each design, verify it visually, and then present the set. Sequential generation makes the owner wait through N round trips instead of one. The skill illustrates the sequential approach with eight designs generated and shown singly, leaving the owner watching "a slow drip for 10 minutes."